Why would a private claude.ai project in the new projects experience be protected from the moment it was created, usable only on devices registered as trusted? This can happen when someone creates it on a trusted device while a particular organization setting is on, and disabling the setting later doesn't lift the protection. To see the setting, open **Organization settings**, go to the Capabilities page, and look under **Remote sessions** for **Require trusted devices**.